**13+ Git tools and 100+ GitHub tools through MCP**

Two servers for the Model Context Protocol (MCP) extend an agent beyond its local capabilities in Anthropic's Claude Agent SDK cookbook. The GitHub MCP Server contributes 100+ tools for integrating with the GitHub platform, while 13+ tools for version control and repository analysis come from the Git MCP Server. The goal is an agent that participates in DevOps workflows. In the claude-cookbooks repository this is recipe 02, paired with the `observability_agent/` folder and named "The Observability Agent".